**The MCP server moved to a new URL**

When an MCP server's address changes, the Claude Managed Agents credential that lets agents reach it under their own identity can't simply be edited. The address lives in `auth` (`Auth` in C# and Go), and none of those fields accept updates. Write down what the credential holds now, archive or delete it, then create another with the new URL. Relabeling needs no such replacement, because `display_name` and `metadata` stay editable on a `wag` credential for workload authorization grants, which are in beta.